Hours into a benchmark of several hundred questions, Katrin's script crashed on a single one, and the remaining questions never ran. The cause was a response with `stop_reason="refusal"`, which her loop treated as unexpected and raised as an error.

For benchmark runs on the Claude Messages API, each per-question call belongs inside try/except. One refusal or unrecoverable error then scores that question as zero instead of aborting the whole run. In the Claude Cookbook's Python agentic search harness, `sample()` runs one question to completion and raises `RuntimeError` on any stop reason other than `end_turn`, `pause_turn` or `max_tokens`. `grade_response()` then scores the answer with a grader model:

```python
scores = []
for q in SAMPLE_QUESTIONS:
    try:
        r = sample(q["problem"])
        g = grade_response(client, GRADER_MODEL, q, r["text"])
        scores.append(g["f1"])
    except Exception:
        scores.append(0.0)
```

This complements the SDK's automatic retries, which cover connection errors and 408, 409, 429 and ≥500 responses.